Any 400 errors that the preserved-thinking check returned during earlier eval runs affect whether the resulting score can serve as a reference. The Claude API runs this check on models such as Claude Haiku 5.5, and can fail a request whose earlier turns were edited before a `thinking` block was replayed. If past runs hit those 400s, their score is not a clean starting point. Only a score from runs free of them qualifies as a clean Arm 1 baseline in the three-arm protocol, the experiment that validates the migration.